Multiple agents supporting business processes is the last of four outcomes that Anthropic expects as a financial institution implements AI agents. Before it come secure infrastructure that meets compliance requirements, then a validated agent with documented performance metrics, then an approved agent running in production with monitoring. In order, the phases that deliver the four outcomes are Technical Foundation, Pilot Development, Production Readiness, and Scaling and Optimization, which together form the timeline template in Anthropic's financial services guide to building autonomous AI agents.